Priya runs marketing for a small chain of climbing gyms and already does much of her planning in conversations with Claude. She wants to handle her advertising on Spotify in the same place, but she is uneasy about an assistant altering live campaigns without her seeing it first.

Spotify Ads by Markifact, a plugin listed in the Claude marketplace, fits both halves of her question. Its listing says it lets users create, manage and report on Spotify Ads in Claude, which covers setting up new advertising, adjusting what is already running, and checking how it performed. On her worry about control, the listing states: "Every change waits for your approval." So, by Markifact's description, a change to Priya's Spotify advertising made through the plugin would not go ahead until she approved it.